**How do I make a human sign off on every tool call when my agent runs on Bedrock?**

Claude Managed Agents on Amazon Bedrock (beta) controls this through permission policies, and the one that holds each call for approval is:

```json
{"type": "always_ask"}
```

You need that value in two places. The first is the toolset's `default_config.permission_policy`, the policy that applies across the toolset. The second is every entry in the toolset's `configs` (the per-tool settings) that names some other policy, because an entry's policy wins over the toolset's. If the agent doesn't exist yet, put both settings in the request that creates it. Without an explicit setting, agent and MCP toolsets default to `auto` where it's available, and under `auto` a call can run unapproved.